After each run, Ben's chat bot posts a confirmation to his team's channel, and it keeps reading "Rule enabled for workspace null." The workload identity federation rule was enabled correctly, so he suspects a parsing bug.

His parser is fine. The Claude API's Add Federation Rule Workspace endpoint, `POST /v1/organizations/federation_rules/{federation_rule_id}/workspaces`, responds with a `FederationRuleWorkspace` object whose `workspace_name` field is a string or null. That field carries the workspace's display name when listing, and it is null in the enable response. For the confirmation message, Ben can print `workspace_id`, the tagged ID of the workspace that the rule is now enabled for, which the enable response does include. If the message must show a readable name, it has to come from somewhere other than this response.